A university lab's sysadmin removed the top-level `command` from a local server in Claude Desktop's `managedMcpServers`, and the server vanished on every computer, including the Macs that had a valid command. Plugins' MCP tools stopped working too.

As of Claude Desktop v5.1231.0 (2026-11-10), a local entry without its own `command` was dropped on every device in two cases involving `platformOverrides`, the per-system settings:

- `win32`, `darwin` or `linux` has other values, such as `args`, but no `command`.
- `platformOverrides` holds any other name, such as `windows`, unless all three systems have a `command`.

Her entry had a `windows` block and a `linux` block with only `args`. She renames `windows` to `win32` and either adds a `command` to the `linux` block or removes that block. The plugin failure followed because this was her only entry: when every entry in the list is dropped, the app blocks plugins' MCP tools.